An editor for a charity's annual report asks Claude to fix some wording in a Word file and leave a note on the treasurer's paragraph. Claude will be changing the document's main XML file as well as adding a comment, and that decides how it runs the comment helper.

The docx skill in the anthropics/skills GitHub repository gives `scripts/comment.py` two modes. Directory mode runs against a document that has already been unpacked into a folder. The `.docx`-direct mode runs against the file itself. The skill tells Claude to choose directory mode when it will also be editing `document.xml`, for example to place the markers that anchor a comment, because this saves an unzip/rezip cycle. Otherwise, `.docx`-direct mode is the choice. The editor's job calls for the first form:

```bash
# directory mode
python scripts/comment.py unpacked/ "Fees & expenses cap is too low"

# .docx-direct mode
python scripts/comment.py contract.docx "This cap is too low" -o annotated.docx
```